**Decision guide: what to ask Claude for after the first portfolio draft**

Once Claude has built a portfolio webpage as an HTML artifact (the page's complete code), the next request depends on what you need.

**"I want the page to be a real, live website."** Have Claude deploy it. Claude connects to Netlify through your Netlify connector, takes the code from the artifact and publishes it as a live website, and you do no coding. Ask it to create a new site project, deploy the page, report the URL when the site is live, and explain how to update it later.

**"The page feels static."** Request interactive effects. Claude writes HTML, CSS and JavaScript that add behavior: hover effects, scroll animations, or elements that respond to what a visitor does. A subtle border change on project cards and headings that fade in on scroll are typical requests.

**"My most important project deserves more room."** Ask for a full case study page. Claude can expand a single project to cover the problem, the research phase, the design process, iterations, the challenges and how they were solved, and measurable impact, with sections for wireframes, user feedback and lessons learned.

**"I keep explaining the same style preferences."** Create a Skill, a reusable package that Claude applies to later work. A Skill can hold your visual references, successful examples and specific design preferences, so your standards carry over without being restated. Claude can help you write one: ask it for a content design skill that bundles formatting preferences, aesthetic direction and quality standards into a reusable workflow.